**Reasoning over medical records and billing data**

Cases in PI law require working through large volumes of medical records and billing data. For that kind of work, one company reported that Claude Opus 4.8 brought reasoning, reliability and long-context performance to a new level. It layers its own proprietary PI data, domain expertise and purpose-built workflows over the model. The company making this claim, on Anthropic's Claude for legal teams page, is EvenUp.